Omar freelances for four clients and has dozens of Claude Code conversations in VS Code. He wants to reopen last week's chat about an invoice parser and file it with the rest of that client's work. So far he has tracked conversations in a text file.

The Claude Code VS Code extension covers both tasks, and the controls vary with its **New Look** setting, which changes the design of the chat panel and the sessions list.

To open past conversations from a conversation's editor tab, Omar clicks the **Session history** button. With New Look off, that button may be missing, and he uses the sessions list instead.

To add a session to a group, he right-clicks the session. With New Look on, he chooses **Move to Group...**. With New Look off, he chooses **Add to group** or **New group from session**.